# Worked example: reading a deployment's budget in Terraform

A Claude Managed Agents deployment, meaning a configured instance of an agent, can carry a budget. The budget is a spend ceiling stamped onto each session created from the deployment. This example reads it with the `anthropic_beta_deployment` data source from the Anthropic Terraform provider (`anthropics/anthropic`, public beta).

The data source has three optional arguments: the String `deployment_id`, the nested filter set `find_one_by` and the List of String `betas`. Here the deployment is selected by its unique identifier, and it is assumed to have a budget, because the read-only `budget` attribute is absent when none is set.

```hcl
data "anthropic_beta_deployment" "example" {
  deployment_id = var.deployment_id
}

output "session_cap" {
  value = data.anthropic_beta_deployment.example.budget.limit.max_list_cost
}
```

Suppose the output shows `amount` as "2500" and `currency` as "USD".

**Reading the amount.** The value is in minor units of the currency, which are cents for USD. An amount of "2500" therefore means $25.00, and "50" would mean fifty cents. The format is an integer decimal string with no leading zeros, kept as a string so that float rounding is never applied.

**Reading the currency.** The code is an uppercase ISO-4217 code. `USD` is currently the only supported currency, and the accepted set is closed, growing only when a new currency is priced.

**Reading the cap.** The `max_list_cost` value is the most list cost a session may accrue, so each session here is limited to $25.00 at list price. List price applies regardless of any negotiated discount, which means the cap fires at or before the actual charge.